A university lecturer reuses a deck from last term. Several slides are walls of text, the figures on one are outdated, and a process she explains aloud would be clearer as a picture. She does not want to rebuild the deck from nothing.

Plus AI MCP, a Claude marketplace plugin for working with PowerPoint through Plus AI, is not limited to new decks. It can edit slide content and layouts in existing presentations, and it can generate charts, tables, diagrams and icons. Working in Claude with her Plus AI account connected, the lecturer can ask for the outdated figures to be revised, for a crowded slide's layout to be changed, and for a diagram of the process. Editing presentations requires eligible account access and draws on her Plus AI credits.